Ingrid coordinates shifts at a garden center using a web board where cards slide between columns. Her nephew is building an agent to move a card from Monday to Tuesday, and he planned to name the card and the column by their element handles.

That plan does not fit the `left_click_drag` action in the Claude Messages API browser toolset. The action presses at `from`, drags to `target` and releases, and both ends must be coordinate targets (`BrowserCoordinateTarget`). Element references are not accepted for either one.

```json
{
  "from": { "type": "coordinate", "x": 150, "y": 260 },
  "target": { "type": "coordinate", "x": 420, "y": 260 }
}
```

Each point is given in viewport pixels, with `x` measured from the left edge and `y` from the top, in the same frame as a full-viewport screenshot. An optional `tab_id` selects the tab.